Developers who want to plan and implement from what is on a Miro board can have that content pulled into local spec files. The skill that performs this extraction is `/miro-code-spec`, part of the Miro plugin that connects Claude Code to a user's boards. The plugin's listing presents it as a skill for development workflows.